When every citation in a clinic draft is tagged `[verify]` and the reviewer note above the deliverable says the sources weren't verified, that is how the Claude for Law School Clinics plugin behaves with no legal research tool connected. The plugin keeps functioning in that state, but it handles less of the citation checking itself. Because its citation guardrails rely on a research tool, the README of this plugin (`legal-clinic`, in Anthropic's claude-for-legal repository on GitHub) recommends making that connection before anything else.